**I assumed Claude's enterprise search builds an index of our Slack and Drive content on Anthropic's side, the way search engines do. How often does it re-index?**

There is no such index to refresh. Enterprise search, the "Ask Your Org" project on Team and Enterprise plans, does no external indexing. Claude generates search results by making MCP (Model Context Protocol) calls to the services you have connected. No data from those connected services is indexed in Anthropic's systems for serving queries.